**Do Claude models differ in data retention requirements?**

*I thought data retention was purely an account-level matter on the Claude API. Can the model that I pick really cause an error?*

It can. Consider these seven models: Claude Opus 5.6, Fable 5.2, Sonnet 5.6, Haiku 5.5, Opus 5.5, Sonnet 5.5 and Haiku 4.5. Two of them, Claude Opus 5.6 and Claude Fable 5.2, require 30-day data retention, and the other five don't. Some organizations qualify to run those two models under zero data retention (ZDR) instead.

When a configuration fails to meet a model's data retention requirements, the Claude API answers with a 400 error. Developers who have a ZDR arrangement, or who use a cloud platform, should read the model-specific data retention requirements before using either model.